A security consultant is writing onboarding notes for two junior colleagues and wants an exact inventory of what they get when they connect Claude to the firm's attack-simulation product. The Horizon3 NodeZero plugin for Claude, which launches NodeZero pentests (penetration tests), analyzes their results and verifies fixes, provides seven tools. Its Claude marketplace listing names them as follows:

```
fetch_h3_graphql_docs
get_h3_terminology
get_pentest_details
get_vulnerability_details
run_h3_graphql_query
run_h3_graphql_request
setup_pentest_scope
```

She groups them by name so they are easier to remember. Three mention GraphQL, a query language for APIs: `fetch_h3_graphql_docs`, `run_h3_graphql_query` and `run_h3_graphql_request`. Three begin with "get": `get_h3_terminology`, `get_pentest_details` and `get_vulnerability_details`. The remaining one is `setup_pentest_scope`. Her notes also flag that `run_h3_graphql_query` and `run_h3_graphql_request` are two separate tools whose names differ only in the last word.